**`<name>.claude-sandbox-quarantine-<hex>`**

A folder named in the pattern `<name>.claude-sandbox-quarantine-<hex>` is a new `objects` or `refs` folder that Claude Code renamed after a sandboxed shell command ended. This can happen with Bash sandboxing on when the folder has contents, and those contents stay intact. To put it back:

1. Close Claude Code sessions in the parent folder.
2. Move the `HEAD` file or symlink out of the parent folder.
3. Rename the quarantined folder to `<name>`, its original name.